**Q: Formatting rules for claude-for-legal? Do Markdown tables have to line up?**

Tables don't have to line up. The CLAUDE.md of the anthropics/claude-for-legal repository calls pipe-aligned columns nice but not required, and asks only that the column count stay consistent across a table. Three other conventions apply. All JSON files and `.mcp.json` files (which list the MCP servers a plugin connects to) use a 2-space indent. Every text file ends with a final newline. Lines carry no trailing whitespace.